**My pre-tool check is slow, and Code Mode keeps refusing calls with `the hook did not finish`. What are my options?**

The error means your `PreToolUse` hook timed out, or an agent hook ended without a decision, in a Claude Code session using Code Mode, the experimental feature in which Claude writes JavaScript that makes tool calls. One fix is to give the hook more time by raising its `timeout`. Another, for a `command` or `http` hook, is this setting:

```json
"onFailure": "continue"
```

On v2.1.329 or later, that value sends the call on to permission checks when the hook times out or fails another way. If an agent hook still gives the error, move its check to a `command` hook.